When a custom OpenTelemetry collector stays empty and the Claude for M365 task pane in Excel, PowerPoint, Word, or Outlook shows nothing wrong, the browser's developer tools are the place to check whether exports are arriving. One possible cause is the collector's network location. Browsers can refuse a request that goes from the add-in, which loads from the public internet, to an internal host, meaning one with an address in a private IP range such as `10.0.0.0/8`.